Who can assume the IAM roles that you create for Enterprise Frontier Safeguards (beta) customer-owned storage on Amazon S3? A caller has to belong to Anthropic's AWS organization, supply your external ID, and use a source identity permitted for that particular role. It must also be a role in Anthropic's AWS account `804820989669` with the right start to its name: `anthropic-storage-broker-`, or `anthropic-review-broker-` in the case of the `review` role. To read the complete policy for any role, open your setup file.